Microsoft Foundry offers Agent Skills, Claude's modular packages of instructions and resources, at stable status, with two limits. Only deployments hosted on Anthropic are covered. In addition, Foundry does not support the skill version download endpoint:

```
GET /v1/skills/{skill_id}/versions/{version}/content
```

A developer planning a Foundry integration should confirm how the deployment is hosted and avoid depending on that endpoint.